**Carrying over everything a version manager changes**

Before working, Arjun switches to Node 20 with nvm. He wants Claude's commands to see the same environment, but he doesn't know every variable the switch touches and doesn't want to list them manually.

In Claude Code, a SessionStart hook, which runs when a session starts or resumes, can compare the exported variables before and after the setup. It appends the difference to `CLAUDE_ENV_FILE`, the file where hooks persist variables for later shell commands in the session:

```bash
#!/bin/bash

ENV_BEFORE=$(export -p | sort)

source ~/.nvm/nvm.sh
nvm use 20

if [ -n "$CLAUDE_ENV_FILE" ]; then
  ENV_AFTER=$(export -p | sort)
  comm -13 <(echo "$ENV_BEFORE") <(echo "$ENV_AFTER") >> "$CLAUDE_ENV_FILE"
fi

exit 0
```

The first snapshot precedes the setup commands and the second follows them. The `comm -13` line then appends the changes. Arjun can swap in other setup commands between the snapshots. A hook running in PowerShell has no access to `CLAUDE_ENV_FILE`.